**Which workspaces a registered telemetry destination covers**

A telemetry destination can cover the whole organization (`"all"`), just the workspaces on its list (`"include"`), or everything except the listed workspaces (`"exclude"`). To learn which workspaces the registering request listed, read the `platform_telemetry_destination_workspace_added` activities in Anthropic's Compliance API feed, because the creation record keeps only the kind of scope. That kind is `workspaces.type` in the `platform_telemetry_destination_created` activity from `GET /v1/compliance/activities`.

```json
{
  "workspaces": { "type": "include" }
}
```